To find out which privacy terms apply to a research interview taken in Claude, a participant first checks the day the interview was finished. September 29, 2026 is the dividing date for Anthropic Interviewer, Anthropic's survey tool on its consumer Claude products. A session completed on that day or later falls under one article in the Anthropic Privacy Center, while a separate article covers sessions finished at other times.